The web fetch tool on Claude Platform cannot fetch a URL that appears to contain a credential, such as an API key or a password. There is one exception: the fetch is not blocked by this rule when the credential appears in the system prompt or in the text of a user message. The check is one of the tool's safeguards against data exfiltration.